Channel removal in Claude Tag is not an off switch. A removed Slack channel inherits whether Claude is on, so Claude can come back there. Removal also deletes the channel's Claude Tag data irreversibly. To simply turn Claude off with Anthropic's Terraform provider, keep the resource and set `enabled` to `false`:

```hcl
resource "anthropic_beta_claude_tag_slack_channel" "incidents" {
  slack = {
    workspace_id = "T01ABCD2EFG"
    channel_id   = "C0123456789"
  }

  settings = {
    enabled = false
    # keep the channel's other settings here
  }
}
```

The Claude Tag API is a beta for Claude Enterprise organizations only.